**I'm new to Zoom's Video SDK on Flutter. I've been assuming that the version in the name of the package archive is the version I'm shipping. Is that safe?**

No. The Video SDK Flutter troubleshooting notes in the Zoom plugin, a partner-built Claude plugin in Anthropic's knowledge-work-plugins repository, advise treating the archive's name and the package's metadata independently. Their stated action is to "verify actual package version fields before rollout." The advice comes from a case in which the two were found to disagree: a local archive had a filename indicating `2.4.0`, but its `pubspec.yaml` and changelog content showed `2.3.10` references. Before you roll out, open the package and read its version fields directly instead of inferring the version from the filename.